Over the weekend, an administrator at a marketing firm pointed a model alias in the company's LLM gateway at a different model. On Monday, the logs for Claude Desktop on 3P show `400` responses saying that a thinking block's signature is invalid, all in conversations begun the week before.

This is a known rejection on models with preserved thinking. A conversation from before the routing change sends the earlier model's thinking blocks to the new model, and the provider can answer with that `400`. Version matters in one case: before Claude Desktop 19.28495.1, a conversation that a user reopens after the change leaves those blocks out, provided that the gateway's responses name the model behind the alias.

The administrator makes sure the gateway passes on the provider's status code and error body unchanged. The session then removes the earlier thinking blocks and retries, and users see only the reply.